**Q: I export `ANTHROPIC_BASE_URL` in my shell, yet a Claude Code background session shows `No LLM gateway`. How do I get the gateway to it?**

Open a terminal where the gateway variables are exported, `cd` into the folder that the message names, and run the `claude respawn <id>` command it gives you.

There is one condition. The supervisor, the process that hosts background sessions for agent view (research preview), must itself have been started from a shell that exported the same gateway; otherwise the gateway doesn't reach the session. If your supervisor was started elsewhere, restart it from the terminal where you ran the respawn command, and then run `claude respawn <id>` a second time.